Model Context Protocol (MCP) servers on protocol versions earlier than 2026-07-28 return results with no field that declares the result's type. A client receiving such a result MUST read it as though the type were `"complete"`. Servers that implement 2026-07-28 have no such allowance and MUST send the field, because clients use it to decide how to parse a result. That field is `resultType`, defined on `Result` and inherited by types such as `SubscriptionsListenResult`.